A 15-20% increase in operational efficiency is one of the headline results in a Claude customer case study about customer service operations. The stated cause is optimized responses from Custom Language Models, or CLMs, which turn a client's own content into knowledge bases for digital and human agents. The figure belongs to Humach, the customer experience company whose solution runs on Claude in Amazon Bedrock, and it is the number that the case study reports.